**We run NetSuite and it's already connected. I assume Claude for Manufacturing can just pull our approved supplier list out of the ERP and skip asking me?**

Only partly. The plugin's `onboarding` skill makes the point that an ERP holds vendors, not approvals. Where NetSuite or Infor M3 is live, the skill tells Claude to read the vendor list and then ask you one narrower thing: which of those vendors are approved for which commodity. You are spared retyping vendor names, but the approvals still come from the plant. The skill also directs Claude to request your existing standard clause list and approved supplier list as documents instead of rebuilding them through conversation, on the reasoning that those documents exist and somebody in purchasing has them.